**Q: We commit our Claude Managed Agents agent definitions to git. Will connecting an MCP server put an OAuth token in that JSON?**

It won't, because the definition has nowhere to hold one. MCP (Model Context Protocol) configuration is split in two. The agent's `mcp_servers` array says which servers to connect to, using only `type`, `name` and `url`, and it has no auth field:

```json
{
  "mcp_servers": [
    { "type": "url", "name": "linear", "url": "https://mcp.linear.app/mcp" }
  ]
}
```

The OAuth credentials for those servers go in a vault, a credential store that Anthropic manages on your behalf. You attach the vault through `vault_ids` when you create a session. This split is what keeps secrets out of an agent definition that gets reused.